`agent_toolset_20260401` supplies built-in tools to a Claude Managed Agents (beta) agent, and it can sit in `tools` next to an `mcp_toolset` for the GitHub MCP server. Its `configs` list switches individual tools off by name. A code-review agent written with the Python SDK can pass this `tools` value, which keeps the built-in toolset, turns off `web_search` and `web_fetch`, and adds GitHub's tools from a server declared as `github` in `mcp_servers`:

```python
tools=[
    {
        "type": "agent_toolset_20260401",
        "configs": [
            {"name": "web_search", "enabled": False},
            {"name": "web_fetch", "enabled": False},
        ],
    },
    {"type": "mcp_toolset", "mcp_server_name": "github"},
],
```